**Q: Our overnight refactoring jobs would go better if the model could pace itself as space runs out. Is that a real capability on the Claude API?**

Yes, on two models. The feature is called context awareness, and it exists only on Claude Sonnet 4.5 and Claude Haiku 4.5. As a conversation progresses, these models keep a running account of how much of their context window is still free, the context window being all the text the model can reference, including its own response. A long job can then be managed against the room that is really left, not against a guess. Every other Claude model lacks this feature. Claude Sonnet 4.5 is retired on Anthropic-operated platforms, while partner-operated platforms follow retirement schedules of their own.